A `helm install` of the MCP tunnel chart that pauses before returning, and leaves no setup Job behind after it succeeds, is behaving as designed. This applies to programmatic access, the Workload Identity Federation path of Anthropic's chart version 2.1.0 for MCP tunnels, which are in research preview on Claude Platform. Helm waits for a pre-install hook Job to finish and removes that Job on success without manual cleanup. The Job is the chart's setup component, which provisions the tunnel's credentials.